**Why one managed MCP server runs and another is stopped**

A platform engineer lists two local MCP servers in Claude Code's `managed-mcp.json`. Her company's third-party deployment of Claude Desktop restricts local servers, and she sees one start while the other stays down. Both use variables, so the difference puzzles her.

Where the variable sits decides it. Claude Desktop v3.1623.4 (2026-10-22) changed which servers in that file are stopped by `isLocalDevMcpEnabled` set to `false` or by `allowedPluginMcpServers`:

- A local server that uses `${VAR}` only in its `env` values runs.
- A local server with a variable in its command or arguments is still stopped.

She checks the stopped server and finds `${VAR}` in its arguments. Writing the command and arguments without variables, and keeping `${VAR}` in `env` only, puts it in the group that runs.